**Switching the Claude Code model instantly from a menu**

Someone in the middle of a Claude Code session who wants a different Claude model can pick one from an interactive menu and have it apply straight away. That menu appears when you type `/model` in the session, whether it runs in Claude Desktop or in a terminal. Of the three methods Claude Code provides for changing models, this command is the easiest, ahead of the `--model` launch flag and the `ANTHROPIC_MODEL` environment variable.